**Reading a Claude Code background session's state from a script**

A status bar or scheduler that needs the state of a Claude Code background session should call `claude agents --json`, the supported way to read that state from outside Claude Code. Opening the underlying file and parsing it is the wrong route, because the job directory's files don't form a stable interface. That underlying file, which stores what agent view (research preview) shows for each session, is `~/.claude/jobs/<id>/state.json` under the default config directory.